An ordinary `map[string]any` is enough to express a raw JSON schema for Claude's structured outputs in Go. The map lists `type`, `properties`, `required` (a `[]string`) and `additionalProperties` set to `false`, and Claude's response then follows that schema. In the Claude Go SDK, the map is nested inside the request parameters: `OutputConfig` takes an `anthropic.OutputConfigParam`, whose `Format` takes the `anthropic.JSONOutputFormatParam` that holds it.

```go
schema := map[string]any{
	"type":                 "object",
	"properties":           map[string]any{"urgent": map[string]string{"type": "boolean"}},
	"required":             []string{"urgent"},
	"additionalProperties": false,
}

message, _ := client.Messages.New(context.TODO(), anthropic.MessageNewParams{
	Model:     anthropic.ModelClaudeOpus5_6,
	MaxTokens: 1024,
	Messages: []anthropic.MessageParam{
		anthropic.NewUserMessage(anthropic.NewTextBlock("Is this ticket urgent? The server is down.")),
	},
	OutputConfig: anthropic.OutputConfigParam{
		Format: anthropic.JSONOutputFormatParam{Schema: schema},
	},
})
```